Ingrid, an infrastructure engineer, keeps a note on her desktop with two preferences that she copies into a comment on every pull request: small commits, and no answering reviewers on her behalf.

PR Steward, the Claude Code agent that works on GitHub pull requests, can store instructions that cover every pull request she opens. The steps are:

1. Go to **PR Steward** in **Settings > Code** on claude.ai.
2. Click **Edit** next to **Instructions for Steward**.
3. Enter up to 1,000 characters.
4. Click **Save changes**.

Ingrid enters:

```text
Keep commits small.
Don't reply to reviewers for me.
```

The **Edit** button doesn't show while the **Off** option is selected, so anyone on **Off** selects another option first. Where these personal settings disagree with a repository's `.claude/skills/steward/SKILL.md`, that file applies.